# Code review: a shell script that removes an RBAC Group member

A teammate at a Claude Enterprise organization, the only kind with access to the RBAC (role-based access control) Groups API, submitted this call to the Claude API:

```bash
curl https://api.anthropic.com/v1/organizations/rbac_groups/$RBAC_GROUP_ID/members/$USER_ID \
    -H "Authorization: $ANTHROPIC_API_KEY" > /dev/null
```

**The method is missing.** The beta Remove RBAC Group Member endpoint is `DELETE /v1/organizations/rbac_groups/{rbac_group_id}/members/{user_id}`. The URL is right, but the call needs `-X DELETE` to remove the User from the group.

**The `Authorization` value lacks its scheme.** The API key is passed as a Bearer token, so the header should read `Authorization: Bearer $ANTHROPIC_API_KEY`.

**Leaving out `anthropic-version` is allowed.** That header is an optional string on this endpoint. The revision below includes it with the value `2026-10-21`.

**The response body is discarded.** The endpoint's own error codes are reported at `error.details.error_code` in the body, so sending the output to `/dev/null` loses them. Keep the body, and expect the Claude API's general HTTP errors as well as the endpoint-specific codes.

**Identity provider groups need a note.** The endpoint cannot modify the membership of a group with source type `"scim"`, which marks a group provisioned by an identity provider. A comment should warn the next person who runs the script.

Revised call:

```bash
# Cannot change groups with source type "scim".
curl https://api.anthropic.com/v1/organizations/rbac_groups/$RBAC_GROUP_ID/members/$USER_ID \
    -X DELETE \
    -H 'anthropic-version: 2026-10-21' \
    -H "Authorization: Bearer $ANTHROPIC_API_KEY"
```